An enterprise platform administrator gets several tickets in one afternoon: since developers updated Claude Code, the company gateway has been rejecting requests that it had not received before. The error in the logs is neither a 400 nor a 422.

A likely source is tool search. Claude Code 2.1.359, released January 5, 2027, changed sessions at an Enterprise admin console gateway to send tool search requests, so a gateway may meet these requests after an update and refuse them.

The error code determines the next step. If the gateway refuses tool search requests with an error other than 400 or 422, the fix is to turn off "Enable tool search" in the console. This administrator's case meets that condition, so she opens the console and switches the option off. The instruction applies specifically to errors outside those two codes.